**Q: I'm brand new to this. If I start using Video Creation Skills with Claude, what happens first? Does it go straight to producing a video?**

It doesn't begin with the video. The Video Creation Skills plugin builds your brand kit first, and the videos come after that step. The order fits what the plugin is for: its listing on the Claude plugin marketplace describes the output as branded, narrated videos made by Claude, with word-synced captions. Once the brand kit exists, the plugin voices the videos with a free local voice by default, reviews each one against automated quality gates according to the listing, and exports MP4 files.